Priya runs support for a small accounting app and keeps getting tickets about a login problem her team already documented. Customers say they searched and found nothing. The article is titled around an "authentication failure," a phrase no customer types.

The `/kb-article` skill, part of the customer-support plugin in Anthropic's knowledge-work-plugins repository, drafts knowledge base articles and tells Claude to optimize them for keyword search. Two of its rules fit Priya's case. The first is to use customer language rather than internal terminology: "can't log in" instead of "authentication failure". The second is to include exact error messages, because customers copy-paste error text into search. A rewritten article would therefore say "can't log in" and reproduce the error text word for word as it appears on screen.